An agent hosted on Google Cloud can have Claude apply lessons from past interactions to new tasks by saving them in files and reading them back later. This works whether the agent uses Claude Models on Google Cloud (Google managed) or Claude Models on Google Cloud (Anthropic managed). In both cases the route is the Messages API, and every Claude model is covered. The feature responsible is Claude's memory tool.